**Finding out why the prompt cache last missed in Claude Code**

When a Claude Code session re-processes content that its prompt cache already held, the request counts as a miss, and you may want your status bar to say why. From v2.1.260 onward, Claude Code diagnoses the latest miss and passes its assessment to your status line script in the session JSON. The diagnosis is a likely cause, and it covers only the most recent miss in the main conversation, since subagent requests aren't counted in the prompt cache statistics. The object that carries it is `prompt_cache.last_miss_cause`.